Claude for Word, the Claude add-in for Microsoft Word, reads the content of the document that is currently open. That content includes text, comments, tracked changes, footnotes, tables, and bookmarks. The add-in only accesses the document that the user has open in Word. When the data is highly sensitive or regulated, users should follow their organization's data handling policies.